Anthropic's financial services guide to building autonomous AI agents argues that customers measure a financial institution against every other digital experience they have. It contrasts splitting a dinner bill instantly on a phone with opening a new account, which takes days. According to the guide, each friction point pushes customers toward competitors. Because customer acquisition costs are high, it adds, losing loyal customers to clunky processes "hits twice as hard."